Ingrid starts Claude Code from a shell alias that sets a model, a permission mode, and verbose output. In the Code tab of the Claude Desktop app there is no command line to attach her flags to, and she wants to know where each option went.

Each has a control in the interface. The model picker in the row under the prompt box replaces both `--model sonnet` and the `ANTHROPIC_MODEL` environment variable, and she can use the same picker to change the model mid-session. The mode selector is the equivalent of `--permission-mode`. Verbose view mode stands in for `--verbose`.

For `--resume` and `--continue`, she clicks a session in the sidebar. To pick up a session that she started from the CLI, she types `/resume` in the prompt box, a command available in local sessions only.